**AI Fluency for Scientists (beta): questions and answers**

**What is it?**
It is a structured Claude Academy program, labeled beta, that teaches scientists an AI-fluent way of approaching their work. Its 40 lessons take about 3 hours.

**Does finishing earn a badge?**
No. The course has no completion badge.

**What do learners have at the end?**
They build three things. One is a workspace in which Claude already knows their research, which ends the need to explain it again. Another is an agent that finds the new papers in their field and reports to them every week. The third is a benchmark of five tasks that shows whether a new model is better at their work.

**Why build a personal benchmark when models have public scores?**
New models come out often, and their public scores say little about one scientist's tasks. "Set benchmarks for the progress that matters to you" is the part of the course that supplies a repeatable way to measure whether AI is improving at the tasks the learner cares about. With their own benchmark, learners can judge a new model in minutes, and they settle ahead of time what they will do when it proves better.

**Does the course address sensitive data?**
Yes. One stated outcome is being able to get help analyzing sensitive data without sharing that data.

**How does it treat trust in AI output?**
Two further outcomes cover this. Learners become able to request checkable answers that show the code, assumptions and sources, and to hand off a whole workflow and test whether the result can be trusted.